**One block type, three possible payloads**

Checking only a response block's type reveals nothing about the outcome of a consultation with the Claude API's advisor tool (beta), which lets the request's model ask a more capable advisor model for guidance. Plaintext advice from Claude Opus 4.8, encrypted advice from Claude Opus 5.6 and a failed call all arrive in the same kind of block. The difference sits one level down, in the type of its `content`: `advisor_result` for plaintext, `advisor_redacted_result` for encrypted output, `advisor_tool_result_error` for failure. The constant outer type is `advisor_tool_result`.